**Reusing the first request's params can drop a required value**

A Go loop that copies its original Claude API parameters, appends the tool results and resends has forgotten something under programmatic tool calling. The first request had no container id, but the one answering the pending call must include it, and the API rejects it otherwise. The fix is to take the id from the response and set it through the `OfString` variant of `anthropic.MessageCreateParamsContainerUnion`.

```go
params.Container = anthropic.MessageCreateParamsContainerUnion{
    OfString: anthropic.String(response.Container.ID),
}
```